**Where the ID for resuming a session comes from**

Resuming a Claude Agent SDK session requires its ID, which can be saved while the first query streams its messages. Watch for the result message and read its `session_id` field. In Python, the check is `isinstance(message, ResultMessage)`, with `ResultMessage` imported from `claude_agent_sdk`. The TypeScript version below compares `message.type` with `"result"`; `store` is the session store that mirrors the transcript. The variable stays `undefined` after a connection or process failure, since no result message is produced then.

```typescript
let sessionId: string | undefined;
for await (const message of query({
  prompt: "List the TypeScript files under src/",
  options: { sessionStore: store },
})) {
  if (message.type === "result") {
    sessionId = message.session_id;
  }
}
```